Four detectors in the fraud-detection skill of Anthropic's anthropics/healthcare repository look up a provider's status in datasets from the data.cms.gov DCAT catalog. D9 needs to know who is eligible to order or refer, which the weekly `order_and_referring` table supplies. D10 consults revoked Medicare suppliers in the monthly `revoked_providers`. D14 reads opt-out affidavits from the quarterly `opt_out`. D18 examines HHA, hospice, SNF and hospital ownership through the monthly `owners_*` tables. All four sources share the fetch kind `cms-catalog`.